The Workable MCP server connects an AI assistant to Workable and, according to its Claude marketplace listing, offers 40+ tools spanning the full hiring lifecycle. The listing names five kinds of work that these tools cover: managing jobs, moving candidates through pipeline stages, adding reviews and comments, handling requisitions and offers, and accessing employee and HR data. It says users can do all of this without leaving their AI interface.